One agent edits code, a second hunts for race conditions in it, and a third writes tests. Building that team in Claude Managed Agents (beta) means three separate agent definitions. The reviewer and the test writer run on `claude-sonnet-5-6` and carry no team configuration. The editing agent, named "Engineering lead", runs on `claude-opus-5-6` and coordinates. All three are created with the Python SDK's `client.beta.agents.create`, and only the lead's call includes `multiagent`, whose `subagents` block refers to the other two agents by ID:

```python
"subagents": {"type": "enabled",
              "predefined_agents": [reviewer.id, test_writer.id, {"type": "self"}],
              "inline_agents": {"type": "disabled"}}
```

Here `reviewer` and `test_writer` hold the objects that the two specialist calls returned.